**Building a helper that fills in web forms and reads results off pages, using Claude Opus 4.8 through the Claude API. What's the exact tool name I should be looking up?**

Look up `browser_toolset_20260801`. That identifier belongs to the browser use tool, which Claude Opus 4.8 supports for tasks inside webpages, and filling in forms on a site fits that description.

The browser use tool comes in addition to computer use and does not replace it. Claude Opus 4.8 also supports computer use, through the `computer_toolset_20260801` toolset and the `computer_20251124` tool version. The two toolset identifiers share the same `20260801` suffix, so check the prefix when you copy one: the webpage tool starts with `browser_`.